**Tabnine's evaluation of Claude 3.5 Sonnet**

Tabnine, an AI coding assistant, evaluated Claude 3.5 Sonnet while choosing a language model. Brandon Jung, Tabnine's VP of Ecosystem, says the team was impressed by two things during that evaluation: the quality of the model's code explanations and its accuracy in code completion. Anthropic's case study of Tabnine adds that Claude also excelled in test generation, where it covered tricky edge cases buried deep in the code.